Answers given during setup are not final: they go into a plain-text file that each skill reads every time, and they can be changed afterwards. Users hear this in an orientation message, which also lists what gets maintained for them: a compliance calendar, disclosure schedules, closing checklists, per-deal folders containing diligence grids, and a practice profile covering materiality thresholds, consent style and board format. The message belongs to the `cold-start-interview` skill of corporate-legal, a plugin in Anthropic's claude-for-legal repository.